**Bradley Axen on model recommendations**

Bradley Axen, who works centrally on how Block does AI as its Head of AI Capabilities, said in October 2026 that he wants model recommendations to be really clear. His example named both a model and an effort level, the setting at which the model runs: "Use this model on high as the default for this kind of task." Axen said Block has to make its tools apply such choices automatically as much as possible, and then let experts explore when they want to.